# Worked Example: Carrying Settings Into a Zoom Meeting

A Zoom App lets its user choose settings before a meeting and needs them once the meeting starts. The Zoom plugin's zoom-apps-sdk skill handles this with its "Pre-Meeting Settings" pattern. The pattern relies on a Zoom App being able to run two instances simultaneously, a main client instance meant for settings and dashboards and a meeting instance meant for in-meeting features.

Each instance first learns which one it is. The object returned by `zoomSdk.config()` has a `runningContext` property, which the code compares with `'inMainClient'` or `'inMeeting'`. This config call includes `'getRunningContext'` among its capabilities.

```javascript
const config = await zoomSdk.config({
  capabilities: ['connect', 'postMessage', 'onConnect', 'onMessage', 'getRunningContext'],
  version: '0.16'
});

if (config.runningContext === 'inMeeting') {
  await zoomSdk.connect();

  let settings = null;

  zoomSdk.addEventListener('onMessage', (event) => {
    const msg = JSON.parse(event.payload);
    if (msg.type === 'settings') {
      settings = msg.data;
      applySettings(settings);
    }
  });

  zoomSdk.addEventListener('onConnect', async () => {
    await zoomSdk.postMessage({
      payload: JSON.stringify({ type: 'request-settings' })
    });
  });
}
```

The exchange then runs in order:

1. In the main client, the user's settings are held in an object with `theme: 'dark'`, `language: 'en'` and `notifications: true`.
2. In the meeting instance, `onConnect` fires, which signals that the other instance has connected. The listener posts a `request-settings` message.
3. The main client instance's `onMessage` listener sees that type and answers with `{ type: 'settings', data: settings }`, stringified into the payload.
4. The meeting instance receives the `settings` message, stores `msg.data` and passes it to `applySettings`.